**Claude Tag silent in every workspace of a Grid**

If `@Claude` mentions draw no reaction or reply in channels and DMs across all workspaces of a Slack Enterprise Grid, and nothing was changed on the Claude side, the mentions are probably not reaching Claude in the first place. The break can happen entirely within Slack, leaving Claude's own configuration as it was. The cause to suspect is that the Claude app's organization-level authorization was revoked on Slack's side, which silences Claude Tag for the whole Grid rather than for one workspace.